**Output Styles in the Claude Agent SDK**

One agent often serves several kinds of reader. A startup's chief of staff agent might answer a CEO in the morning and an engineer in the afternoon, and those two people differ in expertise and in what they care about. The Claude Agent SDK handles this with output styles. An output style is a definition, kept in a markdown file of its own, that shapes how the agent writes for a particular audience. With several styles available, a single agent can address each group appropriately, and no separate agent has to be built per audience.

The files live in the `.claude/output-styles/` folder inside the agent's working directory, one file per style. In the Claude Cookbook's chief of staff agent, whose working directory is `chief_of_staff_agent`, the executive style sits at `chief_of_staff_agent/.claude/output-styles/executive.md`.

Each file begins with a simple frontmatter, the block of metadata at the top of a markdown file. It holds two fields, `name` and `description`. The `name` value has to match the file's name exactly, and the comparison is case sensitive, so capital and lowercase letters must agree.

An output style also changes what the agent starts from. The SDK brings Claude Code's capabilities to programmatic, headless use, and Claude Code has a system prompt underneath it. Output styles modify that system prompt and leave out the parts that focus on software engineering. For an agent whose job is financial analysis or executive summaries, this gives the developer more control over a use case that lies beyond software engineering work.